Marisol builds an inventory app for a furniture reseller. Some product photos sit on the shop's website, some arrive from staff phones as raw bytes, and others she refers to by a file ID. She wants Claude to describe all of them without forcing every picture through one path.

The Claude Messages API (`POST /v1/messages`) handles each case with an image content block, `type: "image"`, whose `source` takes one of three forms: base64 data, a URL, or a file ID.

```json
[
  {"type": "image", "source": {"type": "base64", "data": "<base64 bytes>", "media_type": "image/png"}},
  {"type": "image", "source": {"type": "url", "url": "https://example.com/chair.jpg"}},
  {"type": "image", "source": {"type": "file", "file_id": "<file id>"}}
]
```

For the phone photos sent as base64, Marisol has to set `media_type` to one of four allowed values: `image/jpeg`, `image/png`, `image/gif` or `image/webp`.